**Can I just run more tuning rounds to push through a noisy eval?**

More rounds won't fix it. Check the baseline's per-rep scores, meaning the result of each repeated run of your unchanged Claude app on the eval. When those swing widely, a variant's apparent win is indistinguishable from variance, and further edits amount to chasing noise. Two remedies address the measurement itself. You can raise the rep count so each comparison rests on more runs, or you can pick a calmer slice of the eval, a subset whose scores vary little from run to run. Do one of these before the hill-climb starts, since low variance at small rep counts is part of what makes an eval worth climbing.